`group.product` gives the product surface that produced a row's cost in the Claude API's beta Get Cost By Dimension endpoint (`GET /v1/organizations/analytics/cost`). Values include `chat`, `claude_code`, `cowork`, `office_agent`, `claude_in_chrome`, `claude_design`, `claude_tag`, `chat_cowork_unified`, `claude_meetings`, `science`, and `cc_security_autopatch`. `claude_tag` is Claude Tag, the Claude product in Slack, and `cc_security_autopatch` is work that Claude Security runs for the organization. The field is null unless product is in `group_by[]`. It can be null for usage that cannot be attributed to a known surface, and some unattributed usage is reported as "other".